# What remains of Claude Desktop usage data after each administrative action

Usage analytics for Claude Desktop, managed in the Enterprise Admin Console, involves data in two places. Unsent counts of sessions and tokens sit in the user's app, which sends them every few minutes during use and when it quits. Sent counts are stored by Anthropic, as are records of Claude Code outside Claude Desktop downloading the organization's settings. Three actions affect this data in different ways.

Turning off the **Report desktop usage to this organization** switch acts on collection. The effect on apps isn't instant: each one stops at its next configuration check and throws away whatever counts it hasn't yet sent. Anthropic, for its part, stops recording Claude Code settings downloads. Data already stored is kept, although the **Desktop usage** page hides the counts.

Removing a user from the organization acts on attribution. The **Desktop usage** page continues to add that user's counts into the organization's totals, but it displays them with no name or email.

Deleting acts on storage. At **Organization settings > Desktop 3P > Telemetry & updates**, an administrator clicks **Delete** beside **Stored usage data** and then **Delete usage data**, which removes the stored counts and the download records together. What Anthropic retains afterward is a record of the deletion request, made up of the time, the administrator's account ID, and the organization's ID.